Work that grew more complex to generate on one axis and more ambiguous to verify on the other is what Datadog observed as AI-assisted engineering spread across four kinds of task. The range ran from targeted changes such as bug fixes, performance optimizations and bridges to existing services, through large refactors, to replacing large parts with new sharding algorithms and autoscaling redesigns, and on to whole systems: a Postgres replacement for MongoDB, BYOC control planes and ingestion pipelines built from scratch. A July 2026 claude.com article reported that the tool Datadog used across all four was Claude Code.